An operations researcher sees that the last wave of proof attempts on her scheduling problem has returned and asks which text becomes the final document, and whether the earlier draft is kept.

The FINALIZE BRIEF of `/math-proof:siege`, in the math-proof Claude Code plugin, directs the judge (the sub-agent running the attempt) through this step. It first saves the incoming draft as `DIR/judge/finalize_previous_proof.md` in the run directory. It then assembles the final `proof.md` from the best commit result among `DIR/r3_q*.answer.md`, or from the draft if no commit query produced better or no results exist. Where the verify query, the step-by-step check of the draft, found gaps, the judge repairs what is repairable from the material it has. It uses python3 to check every concrete computational claim it relies on.